**`leave_cause` on `meeting_assistant_updated` activities (Claude API compliance feed)**

`leave_cause` is an optional, nullable field on the `meeting_assistant_updated` activity returned by the Claude API endpoint `GET /v1/compliance/activities`. It records why the Claude Meetings assistant, which joins a meeting as a separate participant and writes notes to a Claude project, left the meeting. The field is set only when the activity's `action` is `ended`. It takes one of nine values: `asked_to_leave`, `meeting_ended`, `meeting_idle`, `notice_not_posted`, `participants_not_verified`, `removed_by_host`, `service_ended`, `stop_requested` or `unspecified`.

A partial record:

```json
{
  "type": "meeting_assistant_updated",
  "action": "ended",
  "leave_cause": "removed_by_host"
}
```